Shuffling the order of test cases changes the score of an inventory-management agent built on the Claude API. The cause is a single test database: an early case adds a supplier row, and a later case that expects no such supplier fails. The agent has also been seen opening notes it wrote during a previous attempt.

Each trial in an eval, meaning each (case, rep) pair of test case and repetition, should start from a fresh, isolated environment. Nothing may carry over from an earlier trial: no files, rows, git history, env vars or cached results. Shared state does three kinds of damage. It leaks one case's side effects into another's score, lets an agent read hints from an earlier run, and makes results depend on order. The team should rebuild the database and working directory from clean fixtures before every trial.